**Q:** I'm writing table-driven tests for the Go code that handles Claude's code execution output. Which outcomes do I need rows for?

**A:** Five rows cover it, spread over the two block types in the Anthropic Go SDK. Both blocks hold a union in `b.Content`, and you branch on `b.Content.Type`.

`BashCodeExecutionToolResultBlock` has two outcomes. The type is `"bash_code_execution_result"`, or the block is an error whose reason is in `b.Content.ErrorCode`. An `if`/`else` handles that.

`CodeExecutionToolResultBlock` has three, so it takes a switch:

```go
switch b.Content.Type {
case "code_execution_result":
    fmt.Println("stdout:", b.Content.Stdout, "exit:", b.Content.ReturnCode)
case "encrypted_code_execution_result":
    fmt.Println("encrypted output, exit:", b.Content.ReturnCode, "stderr:", b.Content.Stderr)
default:
    fmt.Println("error:", b.Content.ErrorCode)
}
```

That second block type can appear when another tool in the request lists code execution in its `AllowedCallers`, which `web_search_20260209` and later do by default.